**Reading exercise: trace the entry point of a Claude app before writing its eval**

Before an eval for a Claude-powered flow is built, everyone needs to agree on what is being tested. The answer is the entry point: whichever function, endpoint or script receives the user's input and produces the result that matters. Open it and work through three passes.

**Pass 1: configuration.** Note the model, the provider being called, the system prompt and the tools. The eval has to work with each of these as the code defines them.

**Pass 2: output form.** Follow the return path and decide what comes out. The possibilities are text, JSON, a tool trajectory or a file. An invoice parser might return JSON, while a slide generator writes a file. Take the answer from the code, and take it now, before construction starts.

**Pass 3: visibility.** Check whether a caller can see these fields:

```
model
usage
stop_reason
```

The runner, the script that executes each test case, must record all three per case. If they are missing, the eval report has no way to derive cost or to flag a truncated output.

**When pass 3 fails.** The case to watch for is an entry point that is a streaming proxy or wrapper and does not surface these fields. Propose a small additive change to its final event so that the fields are included, and have the runner capture them there.

**Check your work.** You are done when you can complete this sentence for your flow: "Entry point ___ calls model ___ on provider ___, returns ___, and exposes `model`, `usage` and `stop_reason` through ___."